**Worked example: normalizing a mass criterion for two variants**

Two design variants in a trade study weigh 0.351 kg and 0.418 kg. The steps below follow the trade-study-report skill in the Claude for Manufacturing plugin.

*Step 1: declare the direction.* The skill requires Claude to say, for every criterion and before any weighted total, whether lower or higher is better. Its own sample wording is: "Mass: lower is better, so a 0.351 kg variant scores higher than a 0.418 kg one on this criterion. Confirmed against the matrix header before computing totals."

*Step 2: apply ratio normalization.* This is the default method for a measured criterion, chosen so that proportions survive. A lower-is-better criterion scores `best ÷ value`, and a higher-is-better one scores `value ÷ best`. The best mass here is 0.351 kg.

*Step 3: show the work.* Scores rarely arrive on one scale, so they are normalized before weighting, with raw value, original scale and normalized value side by side and the method named on the table. Without that display a reviewer cannot verify the weighted total, even a correct one.

| Raw value | Scale | Normalized (ratio) |
|---|---|---|
| 0.351 | kg | 0.351 ÷ 0.351 = 1.00 |
| 0.418 | kg | 0.351 ÷ 0.418 ≈ 0.84 |

*Why min-max is not used here.* Min-max normalization would score these two variants 1 and 0, and it would do the same if they differed by a single gram. The skill says not to use min-max with fewer than about four options, because it turns any difference, however small, into 0 against 1 and can flip the ranking on the same data. A method other than ratio normalization is used only where the user asks, and Claude says which one it is.